**Which platforms support background MCP jobs in Claude Managed Agents**

Developers on the Claude API, on Claude Platform on AWS, or on Claude Models on Google Cloud (Anthropic managed) can have an MCP server handle a long call in the background while their agent keeps working, provided that they use an eligible model. Anthropic named those three platforms on December 9, 2026, when it announced the beta of MCP Tasks on Claude Managed Agents.